The results of a message batch come from a dedicated endpoint, GET `/v1/messages/batches/{message_batch_id}/results`. In the Anthropic Python SDK, the response arrives as a `JSONLDecoder` whose item type is `MessageBatchIndividualResponse`. To get it, pass the batch's ID to the `results` method on the batches resource of the SDK client, written `client.messages.batches.results`.

```python
# GET /v1/messages/batches/{message_batch_id}/results
decoder = client.messages.batches.results(message_batch_id)
```